**The `/config` row "Messages from your other sessions"**

**Messages from your other sessions** is a row in Claude Code's `/config` where you select the value of `crossSessionInbound`, the setting that accepts, holds or refuses messages from your other sessions. Your selection is written to your user settings. The row needs Claude Code v2.1.232 or later, and it's absent while managed settings or the `--settings` flag sets the key, since a user-settings value wouldn't apply then. The shorthand `/config crossSessionInbound=value` is rejected for this key.